**Q: Two protocol questions for my TypeScript Claude Agent SDK client. How do I tell used context from free space in the usage categories? And does a missing pending-permissions list mean nothing is pending?**

Version 0.3.268 addressed both.

It added `kind` to each category in the `get_context_usage` control response. The values are used, free, buffer and deferred, matching the `context_usage` rows of the `/context` result.

On the second question, a missing list does not mean an empty queue. The same version changed the `initialize` success response to always include `pending_permission_requests`, which is empty when nothing is pending. The point of that change was to let clients tell "nothing pending" apart from an older CLI, so treat an absent field as a sign of an older CLI.